Two outcomes point to the same conflict in the Claude Messages API: a response produced without thinking, or an error in place of a response. Both can occur when a request dictates how Claude's turn begins, either by requiring a tool call or by writing the first words of the reply. When debugging missing reasoning or such an error, check the request for a forced tool call or a prefill.